**Design note: retrieval for a documentation assistant on Claude**

*Goal.* The assistant answers questions from an internal knowledge base through retrieval augmented generation (RAG), in which relevant passages are retrieved and handed to Claude along with the question. The basic layout follows the Claude Cookbook RAG guide of July 2, 2024, which uses an in-memory vector database and embeddings from Voyage AI. The considerations below come from that guide's recorded evaluation.

*Labeling embedded text.* Two kinds of text pass through the embedding step: passages from the knowledge base and questions from users. The `input_type` argument for embeddings states which type of input text is being embedded, and its values are "document" and "query". This design uses "document" for knowledge base passages and "query" for user questions.

*Sizing retrieved content.* How much retrieved information a model can use is set by the size of its context window. With a larger window the model can make better use of what retrieval returns, which shows up in the quality of its generated responses. The amount of material passed to Claude per question is therefore planned around the context window of the model selected for generation.

*Reference material for implementers.* Engineers who want runnable examples can turn to the Claude Cookbook, whose interactive Jupyter notebooks demonstrate functionality including embeddings and PDF handling. The RAG guide requires API keys from both Anthropic and Voyage AI.